**I live in the terminal. Any CLI route for saying yes or no to an agent's tool calls?**

There is one for Claude Managed Agents (beta):

```
ant beta:sessions connect
```

The command shows the call that is waiting. When you choose to allow or deny it, the command sends the `user.tool_confirmation` event, the same event an application would otherwise send from code to answer a paused call.

The calls that wait are those evaluated as `ask`, which happens under the `always_ask` permission policy or under `auto` when the server reaches no determination. A call that the server denied under `auto` is not waiting on you and cannot be overridden.